`getAssetLineage` and `getDownstreamBiReports` are two tools of the Monte Carlo MCP (Model Context Protocol) server, a data & AI observability integration in the Claude marketplace. The first covers the lineage of an asset. The second covers downstream BI reports, where BI means business intelligence. Exploring lineage is one of the capabilities that the marketplace listing states for the server.

```
getAssetLineage
getDownstreamBiReports
```